**How do I stop plugin auto-updates on just one SSH or WSL host that we reach from Claude Desktop on 3P?**

Configure the host rather than the user's device. In Claude Code's managed settings on that host, set `DISABLE_AUTOUPDATER` to `1` inside `env`. If the host had no managed settings before, set `parentSettingsBehavior` to `"merge"` too. Without it, the new settings replace the policy that Claude Desktop supplies.

```json
{
  "parentSettingsBehavior": "merge",
  "env": {
    "DISABLE_AUTOUPDATER": "1"
  }
}
```

These host-side updates occur with Claude Desktop on third-party (3P) 20.3155.0 or later, or 19.39161.0 or later with the Enterprise Admin Console, on Linux or macOS SSH hosts and in WSL.